Between the Microsoft Foundry settings and the final fallback to the active or default profile on disk, the Anthropic CLI (`ant`) makes one more check when resolving credentials. That step is for Amazon Bedrock, and it is available from `ant` 2.15.0. Since the first match wins, matching Foundry settings pre-empt it, while it in turn pre-empts the on-disk profile. It is switched on by passing `--bedrock-region` or by setting `ANTHROPIC_BEDROCK_REGION`.